**Q: If an organization's policy doesn't allow consenting to third-party apps, is there still a way to deploy Claude for Outlook?**

There is. The claude-for-msft-365-install plugin describes an alternative built on the organization's own app. First, register a single-tenant Entra app with the same delegated Microsoft Graph permissions: Mail.ReadWrite, Calendars.Read, People.Read, User.Read and offline_access. Next, grant admin consent on that app. Finally, pass the app's client ID as `graph_client_id` when generating the Outlook manifest. The data flow stays the same as in the standard deployment. What changes is where the approval sits: it lives under the organization's app instead of Anthropic's, and the organization manages consent there directly.